Zero data retention (ZDR) does not cover Dreams, the Claude Managed Agents feature in research preview on the Claude API that curates agent memory from past sessions. One exception exists: self-hosted Managed Agents under Legacy ZDR. The sessions involved are stateful resources, which means their transcripts persist until you delete them.